A geometer suspects that her conjecture will not fall in one run, yet she would value any general theorems found along the way. She asks whether they survive when the search changes direction. In `/math-proof:siege`, from the math-proof plugin, the judge's summary keeps a "Standing results" section from round ESC_ROUND on. It lists, each with its locator, every PROVED ledger line that is a theorem about the problem in general (all parameters), an exact reformulation or reduction of the goal to a named simpler or classical statement, or a complete solution of a natural special case. Results that cannot finish the goal alone still belong there. Entries are never dropped, only marked 'not on the current line', because the final document is built around them if the goal is not reached.